**Design note: what carries over when Claude Code Desktop runs in WSL 2**

A WSL session moves execution off Windows. When the Code tab of Claude Code Desktop on Windows targets a WSL 2 distribution, the session's Claude Code process runs in that distribution together with its tools and git, using Linux paths and the Linux toolchain installed there. Desktop features fall into three groups under this arrangement.

**Working, backed by the distribution's git and toolchain**

- Parallel sessions
- Side chats
- Visual diff review
- Branch and pull request status
- Worktrees

The editor handoff follows the session as well. Choosing "Open in editor" launches VS Code attached to the distribution by way of Remote - WSL.

**Possibly limited**

Manual editing and attachments can be reduced. The file pane may be view-only, and in that case the user asks Claude to make the edit. Attachment support can be read from the **+** menu. A menu that offers **Add files or photos** has the usual entry, while one that shows **Add image** in its place accepts images only.

**Not available**

WSL sessions don't have plugins.

**What this means for planning**

A team whose routine consists of several concurrent sessions, worktrees, diff review and pull request tracking keeps all of those in WSL. A routine that depends on plugins loses them there. For typing into the file pane or attaching non-image files, check the pane and the **+** menu in the actual session.